# Annotated timeline: a months-long Cowork session with gaps

Suppose a user kept one Cowork session going in Claude Desktop on their machine for months, in a Claude Enterprise organization with a finite retention period. The Compliance API's local session messages endpoint returns the transcript oldest first. Selected records follow, identified by `provenance`, the field that describes how each message's content was captured.

1. **`content_unavailable`, reason `retention_elapsed`.** The earliest calls have aged out. One placeholder stands for all of them, and retained messages follow. Once every call ages out, the endpoint returns 404, the same status given for nonexistent sessions, sessions in organizations the key cannot read, and sessions under zero data retention. A malformed ID gives 400.

2. **`null`.** Ordinary verified turns.

3. **`content_unavailable`, reason `client_aborted`, assistant role.** The user canceled before the response completed. They may have seen partial output, but none of it is included. User-role turns never carry this reason.

4. **`content_unavailable`, reason `not_captured`.** Nothing is available for this turn, though its neighbors are intact. You cannot conclude that no record exists, because turns withheld under Anthropic's data-handling policies are reported identically.

5. **`synthetic_marker`.** The endpoint generated this record itself, as it does for the system prompt stand-in. Here it notes that the client compacted its history.

6. **A second `synthetic_marker`.** The compacted history contained assistant messages and retention is finite, so the transcript withholds that new content through its last assistant message. Only the user messages after that point appear, then the session resumes. Without both conditions, the transcript would simply continue with the new content the client sent.

Any message typed `client_asserted` in a transcript like this is assistant text that the client supplied as history and that could not be matched to a captured response. Its authorship is unverified.